In the Claude Java SDK, `addBeta` is a batch-level setting for Message Batches, which run Messages API requests asynchronously. It is called on the outer `BatchCreateParams` builder, the same one that takes `addRequest`. It does not go on `Request.Params`, the per-request object that holds the model, `maxTokens` and messages. A batch with a beta is sent through `client.beta().messages().batches()`.

```java
import com.anthropic.models.beta.messages.batches.BatchCreateParams;

BatchCreateParams.builder()
    .addBeta(betaName)   // on the outer builder
    .addRequest(first)
    .addRequest(second)
    .build();
```